Token usage and errors broken down by end user, tool use followed into a developer's own MCP (Model Context Protocol) servers, and traces of Message Batches API requests are three capabilities that Anthropic announced together in its claude.com changelog. Anthropic said users can now do all three with the general availability of OpenTelemetry tracing on the Claude Platform.